Typed input is what a Go tool handler works with under the Claude API's beta tool runner: the arguments arrive as a value of a type the program defines, so the code reads a field such as `input.Query` directly. The handler's signature puts a context first and that value second, and it yields result content together with an error:

```go
func(ctx context.Context, input SearchDocumentsInput) (anthropic.BetaToolResultBlockParamContentUnion, error)
```

Such a function becomes a runnable tool when it is passed, after a name and a description, to `toolrunner.NewBetaToolFromJSONSchema(name, description, handler)`. That call can fail, so the error it returns beside the tool needs checking.